Claude Cowork and Claude Code are Anthropic products aimed at different kinds of work. Claude Code is built for software engineering, meaning writing, debugging and shipping code. Cowork is built for non-coding knowledge work: research, analysis, document creation and other multi-step tasks. The two are related in method, since Cowork uses the same agentic approach as Claude Code.